**Q: Our company uses MCP heavily. Can we get a maintainer seat for the company, and how long does a term last?**

There are no company seats. Membership in the maintainer groups of the Model Context Protocol (MCP) is given to individuals, and it is associated with the person rather than their employer. No seats are reserved for specific companies.

The basis for membership is merit. A person receives it after demonstrating expertise and alignment with MCP's direction, so the path for your company's engineers is to show both as individuals.

As for terms, membership has no term limit. Inactivity criteria do exist, though: the MCP Contributor Ladder, which is the canonical definition of each project role, sets them out for each role in its Advancement Process.